A security analyst is sketching how AI agents might handle the alerts that flood in from many sources, knowing that next year's threats will differ from this year's.

Anthropic's April 10, 2026 post "Multi-agent coordination patterns" uses this kind of system as its illustration of the message bus, in which agents publish and subscribe to events. A triage agent classifies each alert by severity and type. High-severity network alerts go to a network investigation agent, and credential-related alerts go to an identity analysis agent. Either investigator may publish enrichment requests, which a context-gathering agent fulfills. Findings then flow to a response coordination agent that determines the appropriate action.

The post gives three reasons for the fit: events flow from one stage to the next, teams can add new agent types as threat categories evolve, and teams can develop and deploy agents independently.